**Q: I'm pretty new to APIs and just want to check on one of my skills from the terminal. Is there a command I can paste for the Claude API?**

Yes. First set two shell variables: `SKILL_ID` for the skill you want and `ANTHROPIC_API_KEY` for your API key. Then run:

```bash
curl https://api.anthropic.com/v1/skills/$SKILL_ID \
    -H 'anthropic-version: 2026-10-21' \
    -H "Authorization: Bearer $ANTHROPIC_API_KEY"
```

This calls the Get Skill endpoint, `GET /v1/skills/{skill_id}`. The first header names the API version, and the second passes your key as a Bearer token. Keep the double quotes around the Authorization header so that the shell fills in the variable. On success, you get a JSON Skill object back.